The `fallbacks` list (`Fallbacks` in C# and Go) names the fallback models for a Messages API request, and the feature is in beta. When the request goes to Claude Opus 5.6 (`claude-opus-5-6`), each entry has to be a permitted fallback model. Including a model outside the permitted set can lead to a 400 error. This rule applies to every migration, whatever model the code called previously.